# A Peer Review of a Delegation Call

Two designers taking Claude Academy's AI Fluency for Creative Work course review a poster that one of them, Mara, made partly with AI. They use the reflection questions from the Delegation and Diligence lesson.

**Jonas:** The lesson's first question is whether you could defend a Delegation call if a peer challenged it. I am the peer. Why did that part of the poster go to AI?

**Mara:** I can answer that. I knew the problem I was solving and I understood the tool before I assigned anything.

**Jonas:** Then Diligence. The course gives three checks meant to help us delegate responsibly: Creation, Transparency and Deployment. Did you work through each?

**Mara:** I did, though I was tempted to drop one of them.

**Jonas:** That is the second reflection question: which Diligence check you wanted to skip, and what the wish to skip it tells you. Note which one it was and think about why.

**Mara:** I will. What else would you ask?

**Jonas:** Whether you checked the finished poster against your own standards. The course advises doing that with completed work when AI has had a part in it.

**Mara:** I compared it with what I expect of my own posters and changed what fell short. I also noticed that my calls on this project resemble ones I have made before.

**Jonas:** The course says that Delegation decisions tend to gather around five recognizable roles. The next lesson names them and asks where your practice already sits.